Asana Dash is a feature of Asana, the agentic work management platform listed on the Claude Marketplace. It surfaces priorities across four kinds of material: meetings, emails, tasks, and conversations. The purpose that Asana's listing gives for the feature is that users know what needs their attention next.